A warehouse manager pastes the address of a workflow into her company's assistant and gets "unknown skill", because the address never appeared in the server's catalog. Ingrid, who develops the assistant, had treated that catalog as complete.

Under SEP-2640, the Model Context Protocol (MCP) Skills Extension (created 2026-04-23, status Final), a `skills/list` result may be empty or partial. Its non-normative host guidelines say a host should accept skill URIs it has never seen listed. No extra tool is required: when the skill-loading tool `read_skill` is called with a server and URI pair missing from the host's registry, the host calls `skills/get`, which returns the same entry a listing would have carried.

The unlisted skill then enters the registry, gets verified and is approved on the same terms as a listed one. A server that does not serve the URI as a skill answers with an error.